StubHub is a large entertainment company based in North America, and Anthropic's customer case study calls it "the world's leading marketplace for live events." Fans use it to find tickets to concerts, games and shows. StubHub builds on the Claude Platform, where it uses Claude to give customers instant support for ticketing issues. According to the case study, this support resolves complex ticketing problems in seconds.